**My Claude Code terminal flickers during long sessions. Is there a setting that fixes it?**

Try fullscreen rendering. It is an alternative rendering path for the Claude Code CLI, meaning a second way of drawing the interface next to the classic renderer. It brings three improvements: the flicker goes away, memory usage stays flat even when a conversation grows long, and you get mouse support. Keep in mind that fullscreen rendering is a research preview, so its behavior may change as feedback comes in. To turn it on from inside a conversation, run:

```
/tui fullscreen
```

If it doesn't suit you, `/tui default` returns you to the classic renderer.